Before he adds anything to Claude, Declan, a freelance illustrator, likes to know exactly what it brings with it. A friend has recommended an add-on for finding a UK holiday rental for his autumn sketching trip, and he wants to see the list of its functions first.

The add-on is Cottages, a plugin in the Claude marketplace for discovering UK holiday cottages. Its page at claude.com/marketplace/plugins/cottages has a heading called Tools, meaning the named functions that the plugin provides, and there are two entries under it:

- `search-cottages`
- `send_feedback`

The names are punctuated differently: `search-cottages` uses a hyphen, while `send_feedback` uses an underscore. The marketplace page gives the two names without a separate description of each tool. With the list checked, Declan can use the "Add to Claude" button on the same page.